Customers suddenly can't sign in to your live Sign in with Claude OAuth app (beta), while test users still can. Ask whether someone switched the homepage from, say, `example.com` to `app.example.com`, or dropped `www.`. Such an edit needs Anthropic's approval before general access returns, and undoing it doesn't restore access. Also check for the words `claude` or `anthropic`, or look-alikes of them, which trigger the same limit. In both cases, the value responsible is the homepage's hostname.